**How should my eval runner handle request retries?**

*I wrote a quick loop that resends failed requests to Claude until they go through, and it keeps the logs clean by not mentioning them. Good enough for an eval runner?*

Two things need to change. Request retries should back off with jitter, meaning the runner waits between attempts and adds random variation to the wait. They should also be counted, so a retry is never silently absorbed the way yours are now. Confirm both behaviors before round 1 of hill-climbing, when you start iterating on the app against the fixed eval. The `runner-scaffold.mjs` runner asserts this by default. Since yours is user-supplied, you have to check it yourself.